Noor administers internal tools and uses Claude Code daily. On Monday it corrected one line of help text. On Tuesday it wrote a script that deletes old user records. She wants a rule for how much checking each deserves.

For a simple one-line change, a quick look at the diff (the lines removed and added, shown by `/diff`) is often all that's needed.

Noor should use both her own review and a Claude review with `/code-review`, which examines the change without the session's history, in these cases:

- The change is bigger than she can hold in her head.
- It touches something sensitive or does something destructive.
- She is about to hand the work to a teammate.

The deletion script is destructive, so it gets both reviews. The help text gets a glance.